Markdown, HTML anchors, inline anchor citations, blockquoted source excerpts and horizontal rules all appear in a finished Westlaw Deep Research report, and each is there on purpose and must stay. For that reason Claude is instructed not to edit, add to, remove from or restructure the report when showing it to the user. It is told to paste `answer_text`, the field that carries the report, exactly as received. This verbatim rule is set by the `cocounsel-legal:deep-research` skill, part of the CoCounsel Legal plugin.